**Q: Our service picks a Claude model from a config file, and I want it to fail at startup if that model can't run sandboxed code. What should it look up?**

Query the Models API for the configured model and read `capabilities.server_tools.code_execution.supported`. That value tells you, before any request goes out, whether the model accepts the code execution tool, the Claude API feature that lets Claude run Bash commands and work with files in a sandboxed container.

Watch the path carefully. A top-level field named `capabilities.code_execution` also exists, and it is the wrong one for this check. It answers a narrower question: whether code running inside the tool can call the other tools in your request, as in programmatic tool calling. For a startup guard on tool acceptance, use the field nested under `server_tools`.